Two things made up the tool helpers that Anthropic launched in beta on September 17, 2025. One was type-safe input validation. The other was a tool runner, which automated tool handling in conversations. Together they simplified both the creation and the execution of tools for Claude. The launch covered two client SDKs for the Claude API: the TypeScript SDK and the Python SDK.